**Breaking down spend per project: what to have in place**

To split an organization's Claude usage and cost by project, or by the tags set on projects, you use a beta capability of the Usage and Cost Analytics API. Anyone calling it with an SDK or the `ant` CLI who hits a `400` error or confusing rows should update to the newest release before investigating further. The beta header that belongs to this capability is `analytics-usage-cost-2026-08-24`.